**The cost of manual-only commands**

Making a Claude Code slash command manual-only reduces Claude's autonomy, since Claude can no longer invoke it programmatically. For that reason Anthropic's plugin-dev plugin, in its frontmatter reference, recommends doing so sparingly. It also asks authors to explain the choice in comments inside the command, and to question whether a command that must always be run by hand is worth having. All of this guidance concerns the Boolean frontmatter field `disable-model-invocation`.